**Q: If I ask Claude how my campaigns performed, I gather the ActiveCampaign plugin has a dedicated analytics component for that, and that it looks at automations too. Have I got that right?**

Yes on both counts. The component is reporting-analyst, part of the ActiveCampaign plugin for Claude. It analyzes four things: campaign performance, automation results, email metrics and engagement trends. The plugin's listing says reporting-analyst is for when a user asks how campaigns performed, wants reports or asks about marketing analytics, so a question about past campaign performance is exactly the kind of request it is meant for.